When a crypto organization's chart of accounts is structured in a way that doesn't fit its cost basis mode on Tres Finance, one way out is to keep the existing accounts and change the cost basis strategy to match them. That option should always be put to the user, and it is described as "often the cleanest path". The instruction is addressed to Claude in the lessons learned of `tres-erp-rule-suggestions`, the TRES Finance plugin's skill for ERP rules.